**Four mistaken beliefs about the Claude Platform documentation, corrected**

*"Model prices are printed in one place only."* There are two. The Pricing page at `https://platform.claude.com/docs/en/about-claude/pricing.md` states what a million input tokens and a million output tokens currently cost. Models Overview at `https://platform.claude.com/docs/en/about-claude/models/overview.md` includes pricing too, and sets it beside each Claude model's current ID, context window and comparative latency.

*"Everything about speed is on the Reduce Latency page."* That page, `https://platform.claude.com/docs/en/test-and-evaluate/strengthen-guardrails/reduce-latency.md`, handles techniques for lowering latency and the way to measure it. A comparison of latency between models belongs to Models Overview. Guidance on letting the model know that time matters, and on showing it how much time has passed, is on the Cost Optimization page.

*"If my agent has a `search_docs` tool, it can search the Claude Platform docs."* The tool name proves nothing, since an unrelated MCP server may have chosen the same one. The test is the name of the server that provides the tool: it contains `claude-platform` for the Claude Platform docs MCP server, and a `search_docs` from any other server is a different tool.

*"The Claude Fable 5.2 prompting page is only for prompts written from scratch."* The page at `https://platform.claude.com/docs/en/build-with-claude/prompt-engineering/prompting-claude-fable-5-2.md` addresses instructions and harnesses that were written for earlier models, and it applies to Claude Mythos 5.2 along with Claude Fable 5.2. Its remaining topics are effort, early stopping, approvals, code ownership, progress updates, subagents, built-up caution, and reports and refusals. It supplies prompt text and an order in which to apply the advice.